The advisor strategy, described by Anthropic on April 9, 2026, splits an agent's work between two roles. The executor, Sonnet or Haiku, runs the task end-to-end: it calls tools, reads results and iterates toward a solution. When it reaches a decision it can't reasonably solve, it consults the advisor, Opus. Opus accesses the shared context and returns a plan, a correction or a stop signal, and the executor then resumes. The advisor never calls tools and never produces user-facing output; it only gives guidance to the executor. Anthropic's evaluations filled these roles with Sonnet 4.6 or Haiku 4.5 and Opus 4.6.